A text-to-SQL assistant built on Claude posts its best eval score yet in round four, and the developer is ready to keep the prompt change. She then notices that the baseline run (the unmodified starting point) suffered dozens of timeouts, while round four had almost none, and a few responses came from a model she had not requested.

Eval hill-climbing, the loop of changing a Claude-powered app and re-running a fixed eval, treats a round whose error profile differs grossly from the baseline's as void. The round is rerun, and its score is never compared with other rounds. The evidence is in `errors.jsonl`, which holds each round's infrastructure health: retries, timeouts and served-model mismatches. She reads that file for both runs, confirms the gap, and reruns round four before deciding anything about the prompt.